**Writing an incident runbook: can "temporarily remove the plugin from members" be a step for every plugin we flag?**

Don't write it as a universal step. The Claude Enterprise Plugins API offers two options for taking a plugin away from members while you review it. One is permanent. The other is reversible, and it is for organization-owned plugins.

Your runbook should branch on ownership, which the plugin object reports in `owner`. The value `{"type": "organization"}` marks an organization-owned plugin, where the reversible option applies. A value like `{"type": "user", "user_id": "user_..."}` marks a plugin in a member's personal marketplace, so the runbook shouldn't promise an undoable removal there. If the review might clear an organization-owned plugin, the reversible option lets you give it back afterward.